**Q: What does Claude actually do with my interview transcripts inside Quillit? Can I trace a finding back to where someone said it?**

A: Anthropic's case study describes three transcript-related uses of Claude in Quillit, the Civicom product for qualitative market researchers. Claude summarizes interview transcripts, quickly distilling key points from lengthy conversations. It supports querying of qualitative data, so researchers can ask specific questions about their data. It also generates contextual citations, which are precise references to transcripts and video recordings. Those citations are what let a researcher trace a finding back to the material it came from.